**On-call here. Inclusion proof for one Access Transparency event has been 404ing. Page someone or wait?**

It depends on how long it has lasted. In the transparency log (beta), a `404` from the Compliance API's `GET /v1/compliance/transparency_log/inclusion` means the latest published checkpoint, the signed statement committing to the log's entries so far, does not cover that position. For a `transparency_log_leaf_index` read off an event the Activity Feed served, this is transient: a covering checkpoint is published shortly, so retry after a short delay.

Escalate when the event carries an index and its inclusion proof remains unavailable long after a covering checkpoint should have been published. First confirm that the number came from a served event, because an index the feed never served gets the same `404` with no promise that it is ever covered.